**Briefing: how Outtake secures the Recon Agent**

**Subject.** The Recon Agent is Outtake's long-running autonomous cyber investigator, built on Claude with Claude Code and the Claude Agent SDK. As of Anthropic's article of July 22, 2026, it was live and running investigations.

**Threat.** Prompt injection, where material an agent encounters attempts to hijack what it does, is a real threat. The lesson drawn from Outtake's build is that putting an agent in a sandbox or giving it armor is essential.

**Model choice.** Strength against prompt injection was one of the reasons the Outtake team selected Claude.

**Containment.** Jack Hayford, engineering lead for Outtake's agent platform, explained the exposure: "We gave it a file system and bash and we're sending it to adversarial environments, so the most important problem we had to solve was building a sort of blastbox where you could try to hide your agent from sensitive internals without actually hindering it." The design starts from the assumption that the agent might get hijacked, and the surrounding system is engineered to contain the damage.

**Trust checkpoint.** At the time of the article, Outtake was scoring the level of trust at the exact point where the agent reaches out to the internet. It was implementing a checkpoint that evaluates whatever the agent is about to touch and asks three questions:

- Is this page an impersonation?
- Is it malware?
- Is it trying to prompt-inject the agent right now?

**Limit.** Security looks different from agent to agent depending on purpose, and a blastbox does not suit every agent.